A channel setup error from the Claude Tag API (beta, for Claude Enterprise organizations) is a JSON response that carries its code in `error.details.error_code` and the new Slack channel's ID in `error.details.slack_channel_id`. This example shows a setup request whose model setting was refused:

```json
{
  "type": "error",
  "error": {
    "type": "invalid_request_error",
    "message": "settings.model: must be a model the organization is offered",
    "details": {
      "error_code": "slack_channel_set_up_settings_refused",
      "slack_channel_id": "slch_011CZkZmRt4vNq8sHbYw2KdX"
    }
  },
  "request_id": "req_018EeWyXxfu5pfWkrYcMdjWG"
}
```

The `request_id` sits at the top level, beside `type` and `error`.